Option A and Option B are the two approaches that Claude selects between before starting Task 2 (Financial Modeling) of the initiating-coverage skill in Anthropic's financial-services repository. Option A, described as the most common, is extracting 3-5 years of data from a 10-K annual report or financial statements. Option B uses a file of pre-extracted financials from the user, which should contain 3-5 years of income statement, cash flow and balance sheet data. When Claude extracts, the skill requires pulling all line items from the three financial statements.